**Stating the length requirement twice**

A system prompt full of product rules can run long, and the request for brief answers is then one item among many. For Claude Opus 5, the recommended approach in that case is to say it twice: once as the main conciseness instruction, and again as a short reminder close to the end of the prompt. One line is enough for the second mention, for example inside a `<tone_preference>` block:

```text
<tone_preference>
Keep outputs reasonably concise.
</tone_preference>
```